A subtitle-translation service lists three backup models for lines that Claude declines. Its Java batch job crashed when the first backup returned an error, without trying the other two.

That is the expected non-streaming behavior of the beta client-side refusal fallback middleware, which retries requests ending in `stop_reason: "refusal"`. In the Python, TypeScript and Java SDKs, an error from a retry is raised to the caller instead of moving on to the next entry. The batch job needs to catch it.

Go and PHP raise the error too, with one extra step. If the retry carried a credit token (the value a refusal can supply for its retry) and received a 400 error, these SDKs first send it once more without the token.

The C# and Ruby SDKs instead continue to the next entry when a non-streaming retry fails.